**Spending a remaining balance before removing a Claude account**

Anyone planning to delete a Claude account should first spend the prepaid pay-as-you-go balance on it, because deletion wipes out what remains and no refund follows. That balance consists of usage credits, which cover Claude usage at standard API rates once a Pro, Max, or Ultra plan's included limits are fully used. They work only with an active paid plan. The general refund exceptions for these purchases are cases of fraud and places where local law requires a refund.